**Board-focused visualizations in Claude**

A board-focused visualization is a dashboard or presentation that Claude builds from program data with a nonprofit's board members as the primary audience. Its emphasis belongs on two kinds of metrics: financial health and risk indicators. These are what board members want from the data, in contrast to major donors, who seek impact narratives and return on investment. When requesting an Excel dashboard or PowerPoint deck for a board meeting, state that the board is the audience and ask Claude to give these two areas prominence.